**Sorting three tool features into beta and non-beta**

*Planning next sprint. We're considering the MCP connector, programmatic tool calling and tool input examples on the Claude API, all from Go. My notes list all three as beta. Still accurate?*

Only one of them is. The MCP connector, which gives Claude the tools of a remote MCP server, is beta: the Anthropic Go SDK calls it through `client.Beta.Messages.New` with `anthropic.AnthropicBetaMCPClient2025_11_20` in `Betas`.

The other two need no beta namespace and no header. Programmatic tool calling, which lets code execution call your custom tool, is the `AllowedCallers` field on `anthropic.ToolParam`. Input examples, sample inputs attached to a tool definition, are the `InputExamples` field on the same struct. A tool that sets `AllowedCallers` does need `CodeExecutionTool20260120Param` declared next to it in `Tools`, and that is an ordinary `anthropic.ToolUnionParam` entry.